Seven days without opening the Claude app is enough to pause a widget's updates from Claude and from the app connected to it, and reopening the Claude app is what ends the pause. Short of that, closing the app does not stop refreshes, which usually come every 15 to 60 minutes. Anthropic gave these timings for Claude's iPhone, iPad, and Android Home Screen widgets in its December 14, 2026 beta announcement.